A junior analyst has a pile of notes about her company's marketing tables, formulas and saved queries, and she needs to know what order to put them in. The Domain Reference File Template in the data-context-extractor skill of Anthropic's Data Analyst plugin supplies that order. It is a Markdown file made of bracketed placeholders, such as `[TABLE_1_NAME]` and `[METRIC_1]`, which she replaces with her own details. Its headings run as follows:

```markdown
## Quick Reference
## Key Tables
## Key Metrics
## Sample Queries
## Common Gotchas
## Related Dashboards (if applicable)
```

She fills in the short orientation first, then the tables, the metric definitions, the example SQL and the pitfalls. The last heading is conditional: Related Dashboards is included only if it applies to the domain she is documenting.